Each time a member exports an artifact to a partner, meaning a third-party application in Claude's connector directory, the exported file is offered through a temporary link. The Claude Compliance API logs exactly one activity for that "Send to …" action, even if the partner never fetches the file. It sits in the artifact owner's organization, names the sender as actor, and omits the file name, the file contents and the partner's import. The type in `GET /v1/compliance/activities` is `claude_artifact_sent_to_partner`.